**Q: I'm planning to move our app to Claude Opus 5.6 or Claude Sonnet 5.6. Did Anthropic announce anything about structured outputs that I should know first?**

Yes. A claude.com changelog entry from Anthropic dated Dec 21, 2026 announced that structured outputs no longer guarantee a schema match on Claude Opus 5.6 and Claude Sonnet 5.6. Structured outputs are the API feature in which a developer supplies a schema that the response is meant to follow. The entry, which was aimed at API accounts, told developers to update their apps before switching models. The order matters: change the app first so that it can handle a response that fails to match the schema, and move to Claude Opus 5.6 or Claude Sonnet 5.6 after that.